**Q: Can a broken process wrapper show up as "Couldn't reach the background service"?**

Yes. `CLAUDE_CODE_PROCESS_WRAPPER` is the Claude Code environment variable that names a launcher for Claude Code's processes, and the background service is the process that hosts background sessions. If the launcher is what prevents a session from starting or reaching that service, Claude Code puts the launcher problem inside the parentheses of this message:

```text
Couldn't reach the background service (...)
```

The outer wording is shared with other failures, such as `EACCES` during an npm reinstall, so the parenthesized reason is the part that tells you whether the launcher is responsible.